**How to create a coding agent with the Python SDK**

This procedure creates an agent in Claude Managed Agents, a beta feature whose beta header is `managed-agents-2026-04-01`. An agent is a stored configuration of model, system prompt, tools, MCP servers and skills. The code assumes an already configured Python SDK client named `client`.

1. Call `client.beta.agents.create` with a name, a model, a system prompt and tools:

```python
agent = client.beta.agents.create(
    name="Coding Assistant",
    model="claude-opus-5-6",
    system="You are a helpful coding agent.",
    tools=[
        {"type": "agent_toolset_20260401"},
    ],
)
```

2. Note what the single entry in `tools` does. `{"type": "agent_toolset_20260401"}` turns on the pre-built agent toolset, which lets the agent write code, read files, search the web and more.

3. Read the response. It repeats the configuration that was sent and supplies defaults for any `model` fields that were left out. The string `"claude-opus-5-6"` returns in this expanded form:

```json
{
  "id": "claude-opus-5-6",
  "effort": { "type": "medium" },
  "speed": "standard"
}
```

The response also gains the agent's own `id` (for example `agent_01HqR2k7vXbZ9mNpL3wYcT8f`), a `type` of `"agent"`, a `version`, and three timestamps: `created_at`, `updated_at` and `archived_at`.

4. Keep the agent's `id`. The agent is created once, and every session that should use this configuration refers to it by that ID. There is no need to repeat the create call per session, and a single versioned agent is easier to manage when sessions are numerous.

Claude Managed Agents is offered in beta on the Claude API, Amazon Bedrock, Claude Platform on AWS, and Claude Models on Google Cloud (Anthropic managed). Some behavior differs on Amazon Bedrock.